Claude Code cloud scheduled tasks have limited visibility in the Compliance API. The remote session list, which Claude Enterprise organizations call to list sessions that run in the cloud, leaves out the majority of their runs. There is an exception for projects: a run that belongs to a project in the new projects experience can be returned. The word "can" matters, since project membership makes a run eligible to appear and is not a promise that every such run is listed.